The `/claim-chart` skill in Anthropic's litigation-legal plugin gives every cell of a patent claim chart a state, which is the fourth action of its Map step and follows the characterization of the mapping. Eight states are available: `mapped`, `mapped-doe`, `partial`, `not-found`, `needs-evidence`, `construction-dependent`, `anticipation` and `obviousness-combination`. In `mapped-doe`, "doe" refers to the doctrine of equivalents.